**A 503 means nothing got saved, right? Our pipeline got `registration_pending` while uploading to the Claude Enterprise Plugins API and I assumed the files were lost.**

They were not lost. With `registration_pending`, which comes with HTTP status 503 and appears in `error.details.error_code`, the service did store your files. The unfinished part is a later step: the plugin's skills could not yet be made available to your organization's members.

Your pipeline should therefore not record this as "upload never happened." More generally, an upload that ends in a `500`, a `503`, or a lost response might have been stored, so it is not among the requests that are automatically safe to repeat the way reads are.